When a PDF is corrupted and needs repair, the troubleshooting advice in the research-agent demo's PDF skill (REFERENCE.md, in anthropics/claude-agent-sdk-demos) is a pair of shell commands run in order on the same file. In the example the damaged file is called `corrupted.pdf`:

```bash
qpdf --check corrupted.pdf
qpdf --replace-input corrupted.pdf
```

Both lines call the same program, the qpdf command-line tool, once with the `--check` option and then with the `--replace-input` option.